**Q: Claude Design gave me a first draft that's close, but the spacing is off and one headline needs rewording. How much can I change by hand?**

You have several kinds of direct control in Claude Design, Anthropic's tool for building visuals from a description. For the headline, you can edit text directly. For the spacing, use the adjustment sliders, which Claude creates so that you can tune spacing and color.

You can also leave a comment on any element of the design. For quick visual and aesthetic shifts there are layout controls, which let you drag, resize, and align elements directly. Anthropic's product page groups these options under the heading "Fine-grained control."